Each match report in an amateur football league's stats assistant gets appended to one season file. By spring, a simple question about last Saturday pulls the entire file into the conversation, and nothing stops it from growing further.

The assistant uses Claude's memory tool, which stores files in storage that the application controls, so size limits are the application's responsibility. They come in two parts.

On the storage side, the app should track memory file sizes and cap how large a file can grow.

On the reading side, the developer can consider capping how many characters the `view` command returns. Claude then pages through the rest with `view_range`, reading further portions of the file as needed.

The first limit bounds what the league's server holds. The second bounds how much of the season file enters the context window in one read.